**Q: If I map `jj` to Escape in Claude Code's vim mode, can I still type a word that contains "jj"? And will a stray `j` be left behind when I escape?**

Assume this is in `~/.claude/settings.json`:

```json
{
  "editorMode": "vim",
  "vimInsertModeRemaps": { "jj": "<Esc>" }
}
```

The first `j` goes into your input like any other character. If the second `j` arrives within one second, Claude Code removes that pending character and switches to NORMAL mode, so neither letter is left behind.

When more than a second passes, or a different key comes next, both characters stay as literal text. To write a word containing the sequence, pause between the two keys until the one-second window has closed.